Volunteers cataloging scanned sheet music for a community choir rely on an agent built on Claude Fable 5.1. One of its tools loads a scan and hands it back as a long run of encoded text. Runs that call this tool are sometimes cut short by a refusal, although nothing about the catalog is harmful.

The encoded text is base64, and it is a likely trigger. Claude Fable 5.1 runs safety classifiers, and tools that return base64-encoded data into the model's context can set off a false positive, meaning a benign request blocked in error. Such a request comes back with `stop_reason: "refusal"`.

Anthropic's recommended fix is to remove those tools. The developer should go through the agent's tool list, find every tool whose output contains base64 data, and take it out, so that the encoded data no longer reaches the model's context.